**I fire off lots of throwaway Claude Code runs from a script. How do I stop them saving history and transcripts?**

Set the environment variable `CLAUDE_CODE_SKIP_PROMPT_HISTORY` to `1`. With it set, Claude Code does not write prompt history or session transcripts to disk. It is meant for cases like yours: ephemeral scripted sessions.

The variable isn't limited to scripts. It applies to three kinds of session: an interactive one, a non-interactive run with the `-p` flag, and a session driven by the Agent SDK.

```bash
export CLAUDE_CODE_SKIP_PROMPT_HISTORY=1
```

An `export` in your shell lasts for that terminal session, while putting the variable under `env` in a settings file applies it every time `claude` runs.